**I'm porting the tunnel's `setup` definition into our repo and don't want to drop an argument. What's the full list?**

In the Docker Compose file for a Claude Enterprise MCP tunnel, `setup` sits in the `setup` profile and runs the `tunnel-gateway` image, the one named in `PROXY_IMAGE`, with `/setup` as its entrypoint. After `init` come seven flags:

```yaml
setup:
  <<: *hardening
  image: ${PROXY_IMAGE:?}
  entrypoint: ["/setup"]
  command:
    - init
    - --api-url=https://api.anthropic.com
    - --output=dir:/data
    - --transport=relay
    - --tunnel-id=${TUNNEL_ID:?}
    - --tunnel-domain=${TUNNEL_DOMAIN:?}
    - --skip-token
    - --register-ca
  volumes:
    - ./data:/data
  profiles: ["setup"]
```

`*hardening` refers to the shared `x-hardening` block at the top of the file, so copy that too. The setup component can create the proxy's server certificate and its certificate authority (CA), then add the CA with an Owner's setup token through the tunnel certificate API, which is in beta.